A freelance analytics consultant named Tomás has taken on a new client, a regional furniture retailer. Before proposing any work, he wants an item-by-item picture of how healthy the client's web tracking is, with a verdict beside each item.

Markifact's GA4 Audit, a plugin in the Claude plugin marketplace, reports in that form. According to its marketplace listing, the plugin runs 58 checks on a Google Analytics 4 (GA4) property and gives each check one of three scores: Pass, Evaluate or Fail.

For Tomás, an audit of the retailer's property would therefore mean 58 checks, each with its own score. The listing says the checks range from settings, retention and attribution to events, ecommerce and integrations, so the scores cover several parts of the property he has been asked to assess.